Orderful is an EDI (electronic data interchange) platform that connects companies with their trading partners through an API or the browser. Its web app did not support the 753 document type, the request sat in the backlog, and shipments for one large retailer were delayed. A PM tagged Claude in Slack through Claude Tag, and Claude asked for real examples of the document before opening a draft pull request adding 753 support. The next morning it filed a ticket and opened a second PR for the 754, the retailer's response. Both reached production about two days after the Slack exchange.